Measuring each member's Claude Code usage in a Claude Console organization calls for a dimension that holds steady across sign-in methods. Key IDs don't: the beta Usage and Cost Analytics API fills `api_key_id` when Claude Code made a key during sign-in (a key kept in the Claude Code workspace) and leaves it `null` for a keyless sign-in. The dimension that names the member in both cases, provided they signed in with their Claude Console account, is `actor`.